**Decision guide: when tres-import-contacts checks the TRES address book**

The tres-import-contacts skill, from the TRES Finance plugin for Claude Code, loads names and tags for blockchain addresses from a CSV or XLSX file into the TRES address book. How much checking it does before writing depends on the size of the import.

**Every import.** Once rows are filtered, Claude is to report four things: total rows in the file, rows skipped for a blank name, rows to import, and any duplicates. It then displays a preview table of the first 10 rows to be imported, showing address, name and tags, and asks the user to confirm before proceeding.

**Fewer than 50 rows.** The comparison with existing contacts is skipped, because downloading the whole address book for a handful of contacts adds unnecessary delay.

**50 rows or more.** The current address book is fetched with this GraphQL query, 500 results at a time until all have been read:

```graphql
query AddressBook($limit: Int, $offset: Int) {
  customAccountNameLabel(limit: $limit, offset: $offset) {
    results {
      originalIdentifier
      labelValue
      tags
    }
    totalCount
  }
}
```

The results go into a lookup dictionary keyed by `originalIdentifier.lower()`. Addresses absent from it are reported as new contacts, and addresses that already exist but will get a new name or tags are reported as updates. The user sees this breakdown before the import goes ahead, along with a few old name → new name examples as a sanity check.

**Updates to contacts that already have tags.** These call for a warning to the user, because the mutation `setCustomAccountNameLabelTags` is a replace operation. Importing `["Vendor"]` for a contact currently tagged `["Exchange", "Custodian"]` overwrites the two earlier tags.